`Paginate()` is the C# SDK method that auto-pages a Claude Admin API list. The Admin API manages an Anthropic organization, and its member list is requested with `client.Beta.Organization.Users.List(new() { Limit = 10 })`. With the page from that request held in a variable called `page`, an `await foreach` loop over `page.Paginate()` runs through the results and fetches later pages on its own. C# SDK releases from August 26, 2026 on have these accessors.

```csharp
await foreach (var u in page.Paginate())
{
    // handle one member
}
```